**Q: Claude tokens cost the same everywhere, right? And a cached token is billed like any other input token?**

A: Don't assume either when costing an eval pass for a Claude-powered app. Use the per-token prices of the provider that actually serves the app. First-party Claude prices are not a stand-in for Bedrock, Vertex or any other provider, so look up that provider's rates or ask whoever manages the account.

Cached reads, meaning input tokens served from the prompt cache, are priced lower than base input tokens. The price of a cache read differs by model, so no single discount holds for all of them. Check the rate for your model and apply it to the cached portion of the eval's `usage` totals.